A success status is not enough for Claude Code to accept a reply. After a streaming request fails, a non-streaming retry may return success while its body lacks a message from the Claude API. No further automatic retry follows, and the turn finishes with the error for a response that has no Claude API message in the body.